A team with a Git repository full of plugins might look for an API call that turns the repository into a marketplace for its Claude Enterprise organization. The Plugins API does not make that connection, nor does it create or delete marketplaces. Once the marketplace exists, an Enterprise Admin API key can read it and, if the organization owns it, set its default installation setting. The earlier steps of creating and connecting it, and the later step of deleting it, happen in claude.ai.